Between client visits, a field sales representative opens her team's dashboard on a phone and finds everything stacked differently than on her laptop. The build-dashboard skill (`/build-dashboard`) in Anthropic's Data Analyst plugin (GitHub repository anthropics/knowledge-work-plugins) sets a responsive breakpoint, a screen width at which the layout changes, at 768px:

```css
@media (max-width: 768px) {
    .dashboard-header {
        flex-direction: column;
        align-items: flex-start;
    }

    .kpi-row {
        grid-template-columns: repeat(2, 1fr);
    }

    .chart-row {
        grid-template-columns: 1fr;
    }

    .filters {
        flex-direction: column;
        align-items: flex-start;
    }
}
```

At widths of 768px or less, the header and the filters each stack vertically. The row of KPI cards, which show headline numbers, becomes two equal columns, and the charts line up in a single column.